`structuredContent` carries the structured result of a Model Context Protocol (MCP) tool call. In the TypeScript SDK reference implementation of SEP-2106 (an MCP proposal created 2026-01-06, status Final), it can hold any JSON value: an object, an array or a primitive. Its earlier definition, `{ [key: string]: unknown }`, allowed only objects with string keys. Older clients may reject a value that is not a JSON object, so SEP-2106 says that servers returning an array or primitive there must also emit a `TextContent` block containing the serialized JSON, which those clients can fall back to.